At 15:04 UTC on 2026-10-20, priya@example.com attested to a security control, in other words recorded a statement about a recommended setting or practice. In the example Security posture activity from the Compliance API Activity Feed (its `action` is `attested`), that time is the `created_at` value, `2026-10-20T15:04:00.220114Z`. Priya herself appears with `email_address`, `user_id`, `ip_address` (`192.0.2.34`) and `user_agent`, all grouped in the `actor` object whose `type` is `user_actor`.